**What spans should I expect from a Claude Managed Agents session?**

*I'm new to tracing. We turned on OpenTelemetry for our Managed Agents sessions, and some child spans outlast their parents. Is the trace broken?*

It's fine. A span is one step in a trace, and a Managed Agents session gets two kinds at the top: a span for each Sessions API request, and an `anthropic.session.turn` span for each agent turn. When a request starts a turn, the turn span is a child of that request's span. The turn can keep running after the request's server span ends. For example, `anthropic.sessions.events.send` delivers a user message and its server span closes, while the `anthropic.session.turn` it started continues through its model requests and tool uses.